# Worked Example: One Dice Roll Through an MCP App

An MCP App is interactive UI that an MCP server renders inside a Claude conversation. This example follows a request for three six-sided dice through the JavaScript quickstart's `roll_dice` tool, built with `@modelcontextprotocol/ext-apps` 1.7.5 and hosted where Claude can reach it.

**The call arrives.** The server speaks stateless Streamable HTTP, so the message is a POST to `/mcp`, handled by a freshly built server with no session.

**The host finds the UI.** The tool was registered through `registerAppTool`, and its config includes `_meta: { ui: { resourceUri: DICE_UI } }`, where `DICE_UI` is `'ui://quickstart/dice'`. A host that supports MCP Apps reads that field, fetches the resource and renders its HTML in a sandboxed frame.

**The handler answers twice over.**

```js
return {
  content: [{ type: 'text', text: `Rolled ${count}d${sides}: [${rolls.join(', ')}] total=${total}` }],
  structuredContent: { sides, count, rolls, total },
};
```

With rolls of 2, 5 and 4, a text-only host reads `Rolled 3d6: [2, 5, 4] total=11`, while the UI gets the same numbers as an object.

**The frame is notified.** In the HTML, `app` is the SDK's browser client, `show` draws a result, and `$` looks up an element by ID:

```js
app.ontoolinput = ({ arguments: args }) => { if (args) lastArgs = { ...lastArgs, ...args }; };
app.ontoolresult = show;
$("again").onclick = async () => show(await app.callServerTool({ name: "roll_dice", arguments: lastArgs }));
```

`ontoolinput` stores `{ sides: 6, count: 3 }` in `lastArgs`. The host pushes the result to `ontoolresult`, and `show` draws from `structuredContent`, using `content?.[0]?.text` if that object is missing.

**The person clicks Roll again.** `callServerTool` goes through the host with the saved arguments, and the returned result is drawn the same way.